Nadia's deployment pipeline repeats any request that gets a 503. After one plugin upload, the repeat failed with a complaint that the name was already in use, and the plugin was not working in claude.ai.

Her first call to the Plugins API's Create Plugin endpoint, `POST /v1/organizations/plugins`, had returned HTTP 503 with `error_code` `registration_pending`. That code means the Plugin and its version were stored but are not yet usable in claude.ai. In `details`, `plugin_id` and `plugin_version_id` identify what was stored. Retrying the create is the wrong response, because the retry returns `plugin_name_taken`. Nadia's pipeline should skip the retry for this code, keep `plugin_id`, and create a version on the stored Plugin, which completes it.

The Plugins API is available to Claude Enterprise organizations only, and not to Claude Platform (Claude Console) organizations or those with HIPAA readiness enabled.